**Fast mode charges appearing in a session that began on Opus 5.6**

Later turns of a Claude Code session can be billed at the higher fast mode rate even though the session was running Opus 5.6, a model without generally available fast mode on the Anthropic API or subscription plans. Two conditions together explain it. The fast mode toggle was left on, and Claude Code moved the session to a model that has fast mode, such as Opus 5 (research preview). The event that can trigger that model change is a flagged request.